Zoom Video SDK helper methods sometimes return errors unexpectedly in React Native apps, and the Zoom plugin for Claude (anthropics/knowledge-work-plugins) covers this case in its troubleshooting guide. The guide advises confirming that the in-session preconditions for the helper calls are met and re-checking the permission state on the mobile operating system. It also suggests mapping the error enums, the named error values that come back, and logging them for diagnosis.